The `fallbacks` list in server-side fallback, the Claude API beta that retries refused requests on other models, takes at most three entries, and no two may resolve to the same model. Each rule has its own 400 `invalid_request_error`:

```text
fallbacks: List should have at most 3 items after validation, not {count}
```

```text
`fallbacks[{index}].model` '{entry}' duplicates an earlier entry in the fallback chain.
```

Trim an overlong list to three or fewer, and remove one entry of a duplicate pair.